Lessons on an online course platform get edited by an agent running on `claude-opus-5-5`. When one step breaks, the developer's code carries on with the remaining steps, and text lands in the wrong field.

The browser use tool (`browser_toolset_20260801`) on the Claude API has a halt rule for batch actions, meaning turns that hold several browser calls. The application stops at the first failure. That call's result gets `is_error: true` and the application's own description of the error. Every later call is left unexecuted but still answered, with `is_error: true` and one exact sentence:

```json
{
  "type": "tool_result",
  "tool_use_id": "toolu_01Ez4kLb1nQ2vXo8sJ9pWm3c",
  "toolset_name": "browser",
  "is_error": true,
  "content": "Not executed: an earlier action in this turn failed."
}
```

The later steps were planned on the assumption that the earlier ones succeeded. The computer use tool uses a different halt text, so it shouldn't be copied over.